After a phone call, a furniture maker has scribbled notes: a client wants a price for six chairs, and the workshop needs to order more timber. She has to turn the notes into proper documents, and she wants to check them before anyone outside the workshop sees them.

The Zoho Books plugin for Claude, listed in the Claude marketplace, creates sales and purchase transactions. The listing names four kinds: invoices, quotes, sales orders, and purchase orders. Claude builds them from the details that the user shares in the chat. The furniture maker would type the details of the chairs to get a quote and the details of the timber to get a purchase order. The listing then places a step with the user: she reviews the documents in Zoho Books before she sends them.